The backend of a browser-based trivia game is written in TypeScript, and its developer wants Claude to generate fresh quiz questions through the studio's Azure account. A friend who works in Python told him that one main Anthropic package was all she installed, so he is unsure what goes in his `package.json`.

His friend's experience does not carry over. For TypeScript, Claude in Microsoft Foundry is supported by a dedicated package:

```bash
npm install @anthropic-ai/foundry-sdk
```

If the game's server authenticates with Microsoft Entra ID, it also needs the Azure Identity library:

```bash
npm install @azure/identity
```

That second install is only for Entra ID authentication. Anthropic's client SDKs reach Foundry through a platform-specific package or a client class, and TypeScript is one of the languages where the package has its own name, `@anthropic-ai/foundry-sdk`.